A market research startup has a home-made agent that reads competitor websites and drafts reports. As runs grew longer, an engineer started writing code to condense the older parts of the conversation and more code to reuse the repeated parts of each prompt. Both pieces now need upkeep whenever the loop changes.

The harness in Claude Managed Agents, Anthropic's beta offering for running Claude as an autonomous agent in managed infrastructure, covers this ground. The harness is the pre-built machinery that drives the agent in place of a custom loop, and it supports built-in prompt caching, compaction and other performance optimizations aimed at high-quality, efficient agent outputs. If the startup runs its report jobs as Managed Agents sessions, caching and compaction come as part of the harness. Staying on the Messages API means the agent loop remains the startup's own code.